**Decision guide: when `/apollo:sequence-load` asks you something**

The `sequence-load` skill, part of the partner-built Apollo plugin for Claude Code and Cowork, loads leads into an Apollo outreach sequence. Some choices it settles alone, and others it hands to the user.

**Does the name you gave match exactly one sequence?** The lookup uses `mcp__claude_ai_Apollo_MCP__apollo_emailer_campaigns_search` with `q_name` set to that name. With zero matches or several, the skill has Claude list all available sequences by Name, ID and Status, and you pick one.

**How many email accounts are linked?** The skill checks through `mcp__claude_ai_Apollo_MCP__apollo_email_accounts_index`. A single account needs no decision, as it is used automatically. Multiple accounts are shown to you along with a question about which should send.

**Do you accept the credit cost?** This question always comes before enrichment: "Add these [N] contacts to [Sequence Name]? This will consume [N] Apollo credits for enrichment." Claude is instructed to wait for your confirmation before going on.

**What comes after enrollment?** The skill offers four options:

- If you want more leads, choose *Load more* to find and add another batch.
- If you want to check the result, choose *Review sequence* for the sequence details and all enrolled contacts.
- If someone should come out, choose *Remove a contact*, which uses `mcp__claude_ai_Apollo_MCP__apollo_emailer_campaigns_remove_or_stop_contact_ids`.
- If someone should be held for a while, choose *Pause a contact*, which re-adds that person with `status: "paused"` and an `auto_unpause_at` date.